**Q: I expected `resources/directory/read` to give me a skill's whole tree, but nested files are missing. How do I walk into subfolders?**

In the MCP Skills extension, `resources/directory/read` is not recursive: each result contains direct children only. You can recognize a child directory by its `mimeType: "inode/directory"`, and you descend by issuing another request with that child's URI.

Two details matter when you write the traversal. Directory URIs have no trailing slash, so the correct form is `skill://code-review/references`. Results also support `cursor` / `nextCursor` pagination, so one response may not cover a whole directory. The method is optional, and a client MUST NOT call it unless the server declares `directoryRead: true`.